**What goes in the sandbox profile for a customer's OAuth token?**

*Setting up a config profile for a Linked billing customer in a sandbox. It's OAuth, so I include my app's `client_id`, right?*

Omit it. When a profile has a `client_id`, the Anthropic SDK expects the file to contain a refresh token and does the refresh on its own. A sandbox should hold only the access token, with refreshes done by your back end.

Create a configuration directory in the sandbox and add `configs/customer.json` with the `user_oauth` authentication type:

```json
{
  "version": "1.0",
  "authentication": {
    "type": "user_oauth"
  }
}
```

That is the whole profile file. This setup uses Claude Platform OAuth, which is a beta service.